**Pause Project (Claude Desktop, Code)**

Pause Project was a Code feature introduced in Claude Desktop v1.24012.0, dated 2026-07-21. It paused two things: the project's coordinator and the spawning of new sessions. The user paused a project from settings. A paused project displayed a Resume banner above the composer, the box where messages to Claude are typed.